A fully custom video layout calls for the raw Zoom Video SDK and an interface that the developer builds. That is the guidance on the "Common Issues" page of the partner-built Zoom plugin for Claude, addressed to developers who want granular components. The reason it gives is that the prebuilt alternative, the Zoom Video SDK UI Toolkit, is tuned for fast, ready-made UI and was not intended to make each internal tile and control available as a first-class primitive.